**Rendering a session's threads as a tree. Where do advisor consultations hang, and what's in their `agent` field?**

Attach them directly under the primary thread. In Claude Managed Agents (beta), advisor threads are part of the session's thread list, and the `parent_thread_id` of each one is the primary thread.

Their `agent` field uses the advisor form and names the model you configured in the agent's `advisor` setting. For an agent set up with `claude-opus-5-6` as its advisor, the value is:

```json
{ "type": "advisor", "model": "claude-opus-5-6" }
```

Checking for `"type": "advisor"` is enough to label those nodes differently from subagent threads. Each consultation runs as its own thread, so a session that consults the advisor several times produces several such children.